One sampling parameter moved off its default can leave a response without its mark. For example, a Claude API call to Claude Opus 4.6 that changes only `top_p` might return unmarked text, and a non-default `temperature` or `top_k` creates the same possibility. Claude Sonnet 4.6, Claude Opus 4.5, Claude Sonnet 4.5, Claude Haiku 4.5 and Claude Opus 3 (model access on request) are subject to this too. The mark at stake, normally carried by text from supported Claude models, is Anthropic's text watermark.